**Memo to a new teammate: where our telecom agents can be deployed**

Welcome aboard. You'll be working on our fork of Claude for commerce, the open-source blueprint for building a customer-facing shopping agent and a merchant agent for store staff on Claude. It is a reference implementation to fork and adapt. It isn't a supported product or a hosted service.

Each agent is implemented three times: on the Messages API, on the Claude Agent SDK, and on Claude Managed Agents. Those implementations don't all reach the same platforms, and that shaped our plan.

Our company already buys its model access through Claude Models on Google Cloud (Google managed). That points us at either the Messages API runtime or the Agent SDK runtime. Both of those accept five targets: the Claude API, Amazon Bedrock, Claude Models on Google Cloud (Google managed), Microsoft Foundry, or a gateway of your own. The Claude Managed Agents path has no such menu in this blueprint, because it runs on the Claude API. If someone proposes moving us to Managed Agents, they are also proposing that we call the Claude API instead of Google Cloud.

Before you touch any model setting, open the deployment guide in the repository at `github.com/anthropics/commerce-agents`. It tells you, path by path, the place where the platform gets selected and the model ID format that is expected. Check it instead of copying an ID from another project.

One decision is still open, and I'd like your view. There are two routes from blueprint to working agent: the Claude Code plugin that ships with it can build the agent against our systems, or we can adapt the reference code by hand.